A bike-shop owner's nephew, Tobias, is writing a stock-lookup widget that should appear inside an AI chat. So far his server logic, markup and button handlers all sit in one long file, and he can no longer tell which lines run where.

MCP Apps, interactive UI applications built on the Model Context Protocol, have a typical project layout that solves this by keeping server code apart from UI code. In TypeScript it looks like this:

```
my-mcp-app/
  package.json
  tsconfig.json
  vite.config.ts
  server.ts
  mcp-app.html
  src/
    mcp-app.ts
```

Three files hold configuration: `package.json`, `tsconfig.json` and `vite.config.ts`. The server lives in `server.ts`, which registers the tool and serves the UI resource. The interface consists of the page `mcp-app.html` and the TypeScript module `src/mcp-app.ts`. Tobias moves his tool registration into `server.ts` and his button handlers into `src/mcp-app.ts`.